Up-front thinking off is a setting that some Claude models accept at some effort levels. It acts on time to first visible output, the wait before a user sees any of the reply from the Claude API. It helps only where replies would open with a long think, and it can cost quality, so it suits applications where that first wait is the one that matters and where the eval confirms the result.